**Browser executors and computer use guidance**

A browser executor is the developer's code that carries out calls from the Claude API's browser use tool (`browser_toolset_20260801`) against a browser. It can be built on the guidance written for the computer use tool, the desktop-control tool, because that guidance applies to browser executors too. Three topics transfer: optimizing model performance with prompting, managing screenshot history, and following implementation best practices. The last topic covers action delays, action validation, and logging.